Only a new agent can receive MCP servers from the dialog box that creates Claude Managed Agents sessions in the Claude Console. So if you go to `platform.claude.com/sessions` and click **Create session** intending to use a server behind an MCP tunnel (Claude Platform, research preview), picking an agent you already have will not let you add the server there. Open the **Agent** dropdown menu, select **Create new agent**, and fill in **Name**.